**`passthrough` as a profile's `access_type`**

`passthrough` is the `access_type` value that a user profile needs when Anthropic has limited your organization to billing customers. A user profile is your organization's record for one customer. Under that limit, include `"access_type": "passthrough"` when you create the profile for Linked billing (Claude Platform OAuth, beta); a profile without it can't be billed. If the profile exists already, update its `access_type` instead of creating another.